The resource primitive of the Model Context Protocol (MCP) is app-controlled, and the "Add from Google Drive" option in Claude's official chat interface demonstrates it in action. After the user clicks that option, the application fetches a list of the user's documents and displays them in the UI. The fetch is app-controlled behavior whose purpose is to serve the interface.